With async tools enabled in Claude Managed Agents (beta), Claude invokes custom tools from scripts instead of calling them directly. That delays when a URL in a custom tool's result becomes eligible for `web_fetch`. First Claude must read that the script has ended; afterward it must write out the whole URL in a message or in a later script. From then on the URL can count as coming from an accepted source, except when the result is marked `is_error: true`. Eligibility holds even if the tool merely repeated input that a script constructed.